**A permission policy with its own connection**

A permission policy, the per-group settings in the Enterprise Admin Console for Claude Desktop 3P, can give a group its own connection. In the policy, click **Edit** next to **Inference provider**. The fields begin as a copy of the organization-wide connection, minus the values of request headers. Change what should differ and enter the header values again. From then on the group uses only this policy's connection and model settings, so later changes on the **Connection** page don't reach it, apart from changes to **Disabled models**.